Typed response models for the Claude Messages API advisor tool (beta header `advisor-tool-2026-03-01`) need one optional field on both success variants. It explains why the advisor model stopped generating after the executor model called it, and it reuses the value set of the top-level Messages API field of the same name, typically `"end_turn"`. An `advisor_result` or `advisor_redacted_result` lacks it whenever the tool was defined without `max_tokens`. That optional field is `stop_reason`.